Elena, a microbiologist, has started three online courses and abandoned each after the first week. The material wasn't hard; she just forgot to return.

AI Fluency for Scientists, a beta course on Claude Academy, opens with a 2-minute lesson aimed at this problem, "Set a daily reminder." Elena first picks a time she can keep: 10 minutes that are usually quiet, such as with her first coffee or during an incubation. She then chooses how to be reminded and sets a nudge for each weekday, and finally checks that the first reminder is in place. Since modules take 2 to 7 minutes, one per weekday gets her through the course in about eight weeks. If she misses a day, she picks up where she left off.